An External Storage is Anthropic's Admin API record of a bucket you own, used for Enterprise Frontier Safeguards (EFS) customer-owned storage, which is in beta. Retrieving the record by its ID gives you the bucket's status in `status.type`. With the Anthropic Python SDK:

```python
client = anthropic.Anthropic()

storage = client.beta.organization.external_storage.retrieve(
    "estrg_01SDCCSbTxrXDpWc1phhtcfK"
)

print(f"status: {storage.status.type}")
```

Replace the example ID with the `id` of your own bucket's record.